**What Claude Code keeps in `~/.claude/projects/`**

Look under `~/.claude/projects/` and you'll find the transcripts that Claude Code stores. Each transcript belongs to one conversation, which is linked to the current directory you work in and has a context window independent of any other conversation's. The unit that pairs a directory-bound conversation with its own context window is what Claude Code calls a session.